A bike retailer runs three jobs without model reasoning: a repair-manual writer, a ticket sorter, and a live support chat. Its developer must decide which to move to Claude Sonnet 5.6 and how much to lift each output limit.

Thinking can't be disabled on Claude Sonnet 5.6, and it takes time and uses output tokens. For Messages API code that ran without thinking, these increases to `max_tokens` apply at `low` effort, the setting that minimizes thinking:

| Use case | Recommendation | Raise `max_tokens` by |
| --- | --- | --- |
| Coding, agents, and documents | Move to Claude Sonnet 5.6 | About 16,000 |
| Classifiers | Move to Claude Sonnet 5.6 | About 1,024 |
| Chat and support | Test first | About 1,024 |

The manual writer moves with about 16,000 more tokens, and the ticket sorter, a classifier, moves with about 1,024 more. The chat gets about 1,024 more and a trial first, because replies can start later.